Accelerating drug discovery and de-risking clinical trials are the two goals that Owkin, by its own marketplace listing, pursues when it builds AI agents for biology. Someone who wants to interact with such agents from within Claude can add the connector that bears the same name, Owkin, which is found on the Claude marketplace.